A library's research chatbot took one turn on Claude Opus 4.7, for which the code dropped the `role: "system"` messages and folded their text into the top-level system prompt. The code then saved that rewritten version. On returning to Claude Opus 5.5, the next request failed with a 400 error.

Opus 4.7 rejects system messages, so the rewrite was right for that request alone. On models with preserved thinking, such as Opus 5.5, each thinking block (resent reasoning) is tied to the `system`, `tools`, and messages that came before it. The Claude API's prefix check can fail when any of those differ.

Never write the temporary version back to storage. On returning to a model that accepts system messages, send the full stored history, system messages included, with the original system prompt and the original tools.